**I'm running self-hosted Claude Managed Agents with Docker Compose. The email options all have `CMA_` environment variable names, so I was going to put the whole lot in `.env`. Is that right?**

No. On Docker Compose, and on Kubernetes as well, every email setting except the password belongs in the server's settings file. A typical block looks like this:

```yaml
mail:
  host: smtp.example.com
  from: cma-server@example.com
  recipients:
    - alerts@example.com
  username: mailer
console:
  url: https://cma.example.com
```

The password is the exception. You set it as `CMA_MAIL__PASSWORD` in the server's environment, which on Docker Compose means adding it to `.env`. For a Kubernetes deployment, the YAML above goes under `config` in your existing `server` block. If your file already has a `console` section, add `url` there, because the server doesn't start with two `console` sections.